A Claude user can view and change everything that Claude remembers, Anthropic says. Context belonging to one project stays apart from that of other projects so nothing bleeds together, while the user's preferences are learned from one conversation to the next. Anthropic attributes these three behaviors to Claude's memory on the page "Switch to Claude without starting over," which also presents memory import from other AI providers.